The earlier store, in a Claude for M365 restore on Windows, is the folder that was last written just before chat history stopped appearing in the add-in. An IT administrator finds it by comparing the `.indexeddb.leveldb` folders and any folders named exactly `https_pivot.claude.ai_0` under `%LOCALAPPDATA%\Microsoft\Office\16.0\Wef\webview2`. If the match is a folder named exactly `https_pivot.claude.ai_0`, it is in the newer format, the restore steps can't restore it, and the administrator should stop there.